Each of Anthropic's ten financial services agent templates, announced on May 5, 2026, is offered in two forms. One is a plugin for Claude Cowork and Claude Code, available on all paid plans. The other is a cookbook for Claude Managed Agents, intended for firms that want to run the agent programmatically. Both forms exist for every template in the set, including Pitch builder, KYC screener and Month-end closer.